**Recovering from `Cloud sessions cannot be created from a --restricted session`**

`Cloud sessions cannot be created from a --restricted session: they would not enforce it.` is the error Claude Code (v2.1.248 or later) prints when a session launched with `--restricted` tries to create a cloud session. There are two ways forward. You can run the task locally, inside the restricted session. Alternatively, if you control how the session was launched, start a new `claude` session without `--restricted` and create the cloud session from that one.